A sales engineer has a prospect meeting next week and wants to show the product with screens full of example records, in a form the prospect can click through. She works in Claude and wonders whether a plugin covers this kind of job.

The Claude marketplace lists one called Reprise, at claude.com/marketplace/plugins/reprise. Its tagline is "Build product tours & live sales demos." According to the listing, Reprise injects demo data and captures screens to create interactive product demos, which are the two steps she has in mind: filling the product with example data and recording its screens. To get it, she opens the Reprise page on the marketplace and selects "Add to Claude," which opens in a new tab.